An operations lead, Hana, has dozens of wallets tracked in TRES Finance. She wants them all checked against outside data in one run and worries that so many requests in a row will get turned away.

The tres-asset-balance-validation skill, which ships in the TRES Finance plugin for Claude Code, accounts for this. It compares TRES balances with DeBank and makes two DeBank calls for each EVM wallet: `all_token_list` for token balances and `all_complex_protocol_list` for DeFi positions. Its rate-limiting rule is to add a 0.3s delay between wallet requests.

The purpose of the pause is to avoid 429 errors, the rate-limit response a server gives when requests come too quickly. In Hana's run, Claude is instructed to wait 0.3 seconds between one wallet's requests and the next as it works through her list.